**Runbook: starting the nightly Managed Agents job (C#)**

This runbook covers the scheduled task that launches one Claude Managed Agents session each night through the beta methods of the Anthropic C# SDK.

**Before launch.** Confirm that configuration holds the agent ID and the environment ID. A session is attached to an agent and an environment that were created earlier, and the launcher passes their IDs as `Agent` and `EnvironmentID`.

**Settle the cap now.** The budget is part of the creation request. Once a session exists without one, there is no way to add it, so the figure has to be agreed before the task runs.

**Convert dollars to cents.** `MaxListCost.Amount` is a string in cents:

| Intended cap | `Amount` | `Currency` |
|---|---|---|
| $5 | `"500"` | `"USD"` |
| $25.00 | `"2500"` | `"USD"` |

**Launch.**

```csharp
using Anthropic.Models.Beta.Sessions;

var session = await client.Beta.Sessions.Create(new()
{
    Agent = agentId,
    EnvironmentID = environmentId,
    Budget = new() { MaxListCost = new() { Amount = "2500", Currency = "USD" } },
});
Console.WriteLine($"Trace: https://platform.claude.com/workspaces/{workspace}/agents/sessions/{session.ID}");
```

**Record the trace link.** The last line prints the address of the session's trace for whoever is on call. Set `workspace` to `default` when the API key lives in the Default workspace. For a key in any other workspace, set it to that workspace's ID.

**If a session went out uncapped.** Editing the existing session will not give it a budget. Put the `Budget` property back in the launcher so that the next `client.Beta.Sessions.Create` call includes it.

**If the cap looks a hundred times too small.** Someone probably entered dollars. A value of `"25"` means 25 cents.